**How many times Claude Tag retries on its own**

Before leaving for lunch, Amara, a data analyst, notices that Claude in Slack has hit errors and says it will retry automatically. She wonders whether she can walk away, and whether chatting in the thread affects anything.

When a Claude Tag message says Claude will retry automatically, the same conversation wakes again on its own, up to three times. The wait that Claude names grows with each retry, so a later message may name a longer delay than "about 2 minutes".

One action changes this schedule: a newer message from Amara in the thread cancels the pending retry. If she wants the automatic retry to run, she should leave the thread alone. If she wants to retry sooner, she should mention `@Claude` in that thread. When the retries run out, Claude's message asks her for a mention to continue.